**Q: Which setting controls prompt capture in Claude API tracing, and what values does it take?**

It's called the content mode, and it determines whether OpenTelemetry spans (the individual steps of a trace) include model prompts and responses. There are two modes:

| Mode | SDK value | Prompts and responses |
|---|---|---|
| Metadata only (default) | `metadata_only` | Left out |
| Full content | `content` | Included |

Full content also keeps everything that Metadata only records. The mode belongs to each destination, which is where the Claude API delivers its spans, and to each Anthropic SDK client. You pick a destination's mode when you add the destination, and a client's mode when you configure the SDK.